A hiking trail app logs the size of each search vector. After its developer asked for the most compact format on 512-dimensional vectors, the log began showing 64, and a teammate filed a bug about missing data.

Nothing was lost from the count. The app uses Voyage AI embeddings, numerical vectors of meaning from a third-party provider (Anthropic does not offer an embedding model). With `output_dtype="binary"` or `output_dtype="ubinary"`, available on supported models, each value is quantized to a single bit. Eight of those bits are then packed into one 8-bit integer, `int8` for `binary` and `uint8` for `ubinary`.

The returned list is therefore 1/8 as long as the embedding's actual dimension. A 512-dimensional embedding arrives as 64 integers, and a 2048-dimensional one as 256. Any size check or storage layout in the app should expect the dimension divided by eight, while the logged dimension is the list length multiplied by eight.